**Do subagents follow the same stop rules as the main thread when their scripts are still open?**

They don't. With async tools in Claude Managed Agents (beta), a message to the primary thread leaves scripts open after most stops. On a subagent's thread, the next message after any stop except the budget ends scripts. The conditions are that the message must come before the thread goes idle and that a script waiting only on you stays open. The rule also doesn't apply to an error that comes as a thread starts to run again. Paused scripts differ as well: after a stop other than the budget, the server ends a subagent thread's scripts that it paused because the agent has a lot of unread output.